**Reaching an MCP server from a Go Claude API call requires the beta path**

Connecting a Claude request to an MCP server by URL goes through the beta side of the Anthropic Go SDK. The method is `client.Beta.Messages.New`, the parameters struct is `anthropic.BetaMessageNewParams`, and the `Betas` field must include the constant shown here. The feature that these pieces turn on is the MCP Connector, which has beta status.

```go
Betas: []anthropic.AnthropicBeta{anthropic.AnthropicBetaMCPClient2025_11_20},
```